An agent that worked out a bug's cause in a thinking block, and never stated it in a visible reply, can lose that finding when the Claude Messages API summarizes the conversation with a custom prompt. This holds for Claude Haiku 5.5, Claude Sonnet 5.5 and 5.6, Claude Opus 5.5 and 5.6, Claude Mythos 5.1 and 5.2, and Claude Fable 5.1 and 5.2, which then draw on the visible conversation alone. The setting responsible is `instructions` (`Instructions` in C# and Go) on the beta `compact_20260112` threshold compaction edit. Staying with the default prompt is the remedy.